**Decision guide: restricting, sharing and extending Claude Code subagents**

A Claude Code subagent is a specialized assistant defined by frontmatter and a system prompt. Several features surround it, and each answers a different need.

| What you need | What to use |
| :- | :- |
| Choose which tools the subagent gets | The `tools` frontmatter field |
| Keep a tool but block some of its commands | A `PreToolUse` hook |
| Share subagents across teams or projects | Plugins |
| Give subagents external tools and data | MCP servers |
| Run Claude Code programmatically for CI/CD and automation | The Agent SDK |

The first two rows are the ones most easily confused. Suppose you want an assistant that answers questions from a database. It needs Bash to run queries, so `tools: Bash` is required, yet that line says nothing about which commands are acceptable. A `PreToolUse` hook, which inspects a tool call and can block it, supplies the finer control that `tools` lacks.

The example subagent `db-reader`, a database query validator, is built that way: Bash access plus a hook that blocks commands containing common SQL write keywords. If your goal is that no write ever succeeds, the hook alone is not sufficient, because writes outside its keyword list are let through. Have the subagent connect as a read-only database user.

The last three rows concern reach rather than restriction. Distribute a subagent with a plugin when other teams or projects should have it. Use an MCP server when the subagent has to work with outside tools or data. Turn to the Agent SDK when Claude Code should be driven by code, as in a CI/CD pipeline.